Everything client-facing needs supervisor review: that is the default a law school clinic starts from when its supervising attorney writes a practice-area guide with the legal-clinic plugin in the anthropics/claude-for-legal repository. From there, the supervisor is asked which kinds of work product require review before reaching a client and which ones students may send on their own. The question and its default belong to the review-gates step of the plugin's `build-guide` skill.